The camera button on the Claude Android widget does two things when tapped: it starts a new chat and immediately opens the camera. The user can then capture an image and share it with Claude for analysis. The widget lives on the home screen of devices with Android 8.0 Oreo and above, and interactions started from its camera button count toward the user's usage limit.